On a VM, where you change a setting of Claude Code's self-hosted Agent Proxy depends on where the variable is set. A variable that comes from an `EnvironmentFile=` file is edited in that file, which wins over all `Environment=` lines. Otherwise, override the service file's value with a new `Environment=` line that holds the complete value, placed below `[Service]`, and restart the proxy afterward. The command that opens the place for this line is:

```
sudo systemctl edit agent-proxy
```